`x-api-key` and `Authorization: Bearer` are the two authentication headers used in cURL requests to the Claude Messages API, and each belongs to one kind of credential. The first carries an API key, read here from the `ANTHROPIC_API_KEY` environment variable. The second carries the access token from a sign-in with `ant`, the Claude API's command-line tool.

```bash
# API key
-H "x-api-key: $ANTHROPIC_API_KEY"

# ant CLI sign-in
-H "Authorization: Bearer $(ant auth print-credentials --access-token)"
```